**Q: Has anyone done a clean A/B of prompt caching on an agent, changing nothing else?**

Anthropic did, on September 8, 2026, with Claude Sonnet 5 at the default effort on all 114 tau2-bench retail tasks. Each side ran three times, and only the cache breakpoints were toggled. The cached side had two: one on the system prompt and one on the latest message. Cost per task dropped from $0.223 to $0.062 USD, a 72% saving. The pass rate moved from 79.2% to 76.0%, and every cached run scored at or below every uncached run. That gap is under 4 tasks, though, while identical cached runs ranged from 85 to 93 of 114 across days. At this sample size, the accuracy change is too small to measure.